Signing in to Claude Code with an API key instead of a claude.ai account means the session gets no dedicated directory for Claude's temporary files. The same is true when the session runs through Amazon Bedrock, Google Cloud's Agent Platform or Microsoft Foundry rather than the Anthropic API, and when `enableArtifact` is `false`. Only a session that avoids all three situations receives that directory, which Claude Code calls the scratchpad.